Players of an online chess trainer wait for Claude Opus 5.5 to finish explaining each move, and long explanations feel slow between turns. The app reaches Claude through Claude Models on Google Cloud (Anthropic managed), the Claude API that Anthropic operates and customers reach through their Google Cloud project. The developer had considered cutting explanations short just to get them on screen sooner.

Fast mode is the option to try first, and it needs no change of platform. On October 22, 2026, fast mode became available for Claude Opus 5.5 on Claude Models on Google Cloud (Anthropic managed), the same day that this offering launched.

A week earlier, on October 15, fast mode had left research preview for Claude Opus 5.5, ending the need to request access or send the `fast-mode-2026-02-01` beta header for that model. The October 22 announcement named Claude Opus 5.5 only.